**Briefing: OpenLens coverage and housekeeping tools in Claude**

**Purpose.** OpenLens connects to Claude so that a user can check a brand's visibility in AI-generated answers.

**Coverage.** The connection reaches seven platforms. In alphabetical order they are ChatGPT, Claude, DeepSeek, Gemini, Google AI, Grok and Perplexity.

**Putting items in.** Four OpenLens tools add things: `add_competitors`, `add_prompts`, `add_topics` and `add_prompt_attributes`.

**Taking items out.** Four tools delete things: `delete_competitors`, `delete_prompts`, `delete_topics` and `delete_project`. A fifth, `archive_prompt_attributes`, is named for archiving instead of deletion. Together with the four adding tools, these make nine that add or remove items.

**Runs.** OpenLens gives Claude `get_run_status` and `cancel_run`, along with two tools named for particular kinds of run, `get_readiness_run` and `get_ai_index_coverage_run`.

**Content audits.** Two tools cover audits, and their names separate status from results: `get_content_audit_status` and `get_content_audit_results`.

**Schedule and documentation.** The schedule tool is `get_schedule`. The set also includes `docs_search`, whose name starts with none of the add, archive, cancel, delete or get verbs that open every other OpenLens tool name.

**Example.** A brand that wants to compare itself with rivals on Grok and DeepSeek is within the named coverage, since both platforms are on the list. The tools named for managing those rivals are `add_competitors` and `delete_competitors`.